**UI specification: the session status badge in a chat app built on Claude Managed Agents**

The badge beside each conversation is refreshed by Managed Agents webhooks, the signed HTTPS notifications that Anthropic sends when a resource changes state. A payload holds only the event type and resource IDs, and events can arrive out of order, so the backend fetches the session before it redraws the badge.

| Webhook `data.type` | Meaning | Interface response |
|---|---|---|
| `session.status_run_started` | Sent on every transition to `running` | Show "Working" |
| `session.status_rescheduled` | Transient error, automatic retry under way | Show "Retrying" |
| `session.status_idled` | Awaiting input, or paused at the session budget | Resolve as described below |
| `session.status_terminated` | Ended on completion or on error | Show "Ended", never "Failed" by default |
| `session.outcome_evaluation_ended` | The outcome grader finished one iteration | Add a timeline entry |
| `session.updated` | Name or configuration changed | Reload the header |
| `session.deleted` | Permanently deleted | Remove the conversation without a fetch, since no object remains |

*Resolving the idle state.* An idle agent may want a tool approval, a custom tool result or the next message, or it may have stopped at its budget. The session object carries no `stop_reason` field, so the backend lists the session's events and reads `stop_reason` from the latest `session.status_idle` event. With async tools, the idle webhook might not fire for a call that waits on the application, so the badge cannot rely on it in that case.

*Message box.* When `stop_reason` is `budget_reached`, the message box is disabled, because any further `user.message` event returns a 400. The badge reads "Paused at budget" and points to the only remedy: changing or removing the session's budget.